On the setup checklist of a spreadsheet-formula assistant company, the line "accept Anthropic's terms" is already ticked. Someone ticked it last year, when the company accepted the zero data retention (ZDR) terms. Anthropic has now told the company that its customers apply directly, and the developer who inherited the checklist is about to skip that line.

The line needs to be reopened. A platform whose customers apply to Anthropic for Enterprise Frontier Safeguards (EFS) accepts the EFS terms when it sets up its organization, even if it has accepted the ZDR terms.

The platform's acceptance is also separate from the customer's. Each applicant accepts the EFS terms in the Verification Portal, and their `storage`, `cmek` and `human_review_exemption` features become `active` only after that acceptance and Anthropic's approval.